Forty turns into planning a week of meals, a nutrition coaching agent on Claude Opus 5.6 suggests a dish the client said she dislikes. Her preferences came from a `get_client_profile` tool call at the start, and that result has since been cleared from the transcript.

The clearing came from context editing, the Claude API beta (`context-management-2025-06-27`) whose `clear_tool_uses_20250919` strategy removes old tool results without leaving a replacement. Claude Opus 5.6 and Claude Sonnet 5.6 get no warning before tool results are cleared.

The developer has two remedies. One is to test that the model saves what it needs to memory in time, before the profile result disappears. The other is to list `get_client_profile` in `exclude_tools` so that its results are kept, while results from other tools, such as recipe searches, can still be cleared.